**Questions and answers: bringing the Synapse.org connector to a research team in Claude**

*Who makes the integration, and what does it let a team do?*

The Synapse.org integration for Claude comes from Sage Bionetworks. Through it, researchers discover biomedical data across all of Synapse and see the structure of projects. Authorized users can also retrieve information on their data assets.

*How does it get added for a whole organization?*

On Team and Enterprise plans, an Organization Owner does this. The owner navigates to Organization settings > Connectors, browses all available connectors with the Add button, locates Synapse.org, and adds it for the team.

*Can Claude read the custom metadata attached to Synapse items?*

Yes. Claude can get the custom metadata of entities in Synapse, including the annotations and metadata of a file and the custom metadata fields of a dataset. A request about a dataset reads like this:

```
Show me the custom metadata fields for dataset syn66364675
```

*How does a researcher tell Claude exactly which item is meant?*

The prompt can include the item's syn identifier, an ID made of "syn" followed by digits. This works for projects, files and datasets alike: syn66496696 is the SEA-AD challenge project with agentic track, syn66364675 is a dataset, and syn4553239 is a file. A metadata question about that file names it directly:

```
What are the annotations and metadata for file syn4553239?
```